**Q: My understanding is that in the `k12-lesson-differentiation` skill, support tapers off as students move down a tier worksheet. Correct?**

A: Yes. The skill, from the anthropics/k12-teacher-skills repository, calls this the R7 fade pattern and expresses it through scaffold blocks, the supports placed directly before a task in a tier document. Task 1 gets a scaffold block, Task 2's scaffold is lighter, and later tasks have none. The task text plays no part in the fade, since every tier pulls it unchanged from the `shared` block of `differentiation.json`. Because each task is pulled one at a time under its own key, a scaffold can be placed before Task 1, lightened before Task 2 and omitted afterward.